If the subagents you supplied through `--agents` have no effect in a Claude Code session, check whether safe mode was on for that launch. Claude Code disregards `--agents` completely in that mode, whatever value the flag holds. Safe mode can come from either of two places: the `--safe-mode` flag on the `claude` command line, or the `CLAUDE_CODE_SAFE_MODE` environment variable being set.